An engineering manager wants token figures for a memory cleanup job that a teammate ran on the Claude API some time ago. The teammate says the job has since been archived, and the manager assumes the numbers survive only if someone copied them into a spreadsheet.

The record is still retrievable. The job is a dream, an asynchronous job that reads a memory store and past sessions and writes a reorganized version of the store. The Claude API's Get a Dream endpoint, `GET /v1/dreams/{dream_id}`, returns archived dreams too. With the dream's `drm_...` ID, the manager makes the same request used for any other dream and gets a `BetaDream` object; its example response includes `usage` for token counts, `outputs` for the resulting memory store, and an `archived_at` timestamp.

The Dreams API is in research preview, and its shapes may change without the deprecation period applied to stable endpoints.